**Claude Tag memory that stays in one channel**

Some of what Claude Tag learns is used only where it was learned. A note saved for one channel informs Claude's later threads there and is not applied in any other channel. This holds for public and private channels alike, since each keeps a separate set, and a direct message conversation (DM) keeps notes just for the one user in it. Memory notes with this single-channel scope are called channel notes.